An engineering lead at a small agency, Tomás, was asked to set up product-management help for the founder, who kept drafting specs late at night. Tomás wanted the exact terminal steps so he could do it once and be done.

Installing Anthropic's Product Management plugin takes two commands, run in order. The first adds the `anthropics/knowledge-work-plugins` marketplace, the repository where the plugin lives. The second installs the plugin named `product-management` from that marketplace:

```
claude plugin marketplace add anthropics/knowledge-work-plugins
claude plugin install product-management@knowledge-work-plugins
```

In the second line, the part after the `@` sign, `knowledge-work-plugins`, matches the repository added in the first line. The plugin is primarily designed for Cowork, Anthropic's agentic desktop application, and it also works in Claude Code, so the founder can use it in either.